**Teaching code in "Fraud Review Agent with MongoDB Atlas and Claude Managed Agents"**

"Fraud Review Agent with MongoDB Atlas and Claude Managed Agents" is a cookbook in Anthropic's claude-cookbooks repository whose teaching code lives inline in the notebook. Three groups of code are defined there: the four retrieval pipeline builders, the custom-tool handlers, and the `requires_action` gate loop. None of them is in the companion `mongodb_on_cma` package, which is setup boilerplate limited to the pieces that the notebook imports rather than reads.